**`limit` in List Memories**

`limit` is an optional query parameter of List Memories, the beta Claude API endpoint that lists the contents of a memory store. It sets the maximum number of items on a page, accepts values from 1 to 100, and defaults to 20. One exception applies: with `view=full`, which includes each memory's `content`, a page holds no more than 20 items. Both `memory` objects and `memory_prefix` directory markers are counted against it.

```
GET /v1/memory_stores/{memory_store_id}/memories?limit=100
```